The rubric re-read comes due in eval hill-climbing on a Claude-powered app when one failure bucket, a group of failing cases with a common cause, has resisted three rounds of content that looks correct. At that point the bucket's grading rubric is read again before any fourth round of content is written. The concern is mid-run grader drift: a rubric can be subtly wrong for one feature, and that shows up as a feature that added content cannot move.